A newsroom's help desk gets occasional reports that ordinary Word drafts are refused by Claude even though they carry no restricted label. The developer traces them to file frames, the per-upload messages that Inference hooks send to the newsroom's AI security server on Claude Enterprise, with `sensitivity_labels.type` equal to `not_checked`.

This answer means Anthropic didn't read the Microsoft Purview sensitivity labels or the read didn't finish. Label reads belong to the file checks beta, and while Anthropic pauses them, files that can hold a label return `not_checked`.

Each policy has a cost. Denying blocks harmless files at times, since a read can be skipped, slow, or fail. Allowing lets a labeled file through whenever a read is skipped or fails, including throughout a pause, and someone can build a file to make the read fail. The rule must pick a verdict for this answer explicitly.